**Enterprise Frontier Safeguards and Claude Opus 5.6 on Amazon Bedrock**

Enterprise Frontier Safeguards on Amazon Bedrock offers a route to zero data retention: if you're eligible for it, your own use of Claude Opus 5.6 can qualify. An Amazon S3 bucket isn't required for this. Confirm with AWS that zero data retention is on for your account before you rely on it. If a bucket is already connected, ask AWS whether that bucket receives this model's data. The Cyber Verification Program has its own requirements.